Other skills take the approved 30-day content brief as input, and they get it as structured JSON. The owner's deliverable is the HTML page in the house style, known as the visual artifact; the JSON accompanies that page without modification and is not treated as a second thing delivered to the owner. This division is set by the content-strategy skill of Anthropic's Small Business plugin, in the anthropics/knowledge-work-plugins repository on GitHub.